A support manager chats with his team's agents from Claude Desktop. He asks Claude to retire an old agent and draft a replacement, and finds no tool for either job.

Both gaps are deliberate in the TypeScript MCP server for Claude Managed Agents, found in anthropics/claude-quickstarts under `managed-agents/mcp-server-typescript`. The server wraps the Managed Agents Sessions API as tools but leaves out `agents.archive`, because archiving is permanent with no undo, and one bad tool call could brick a production agent. It also leaves out `agents.create` and `agents.update`, since authoring belongs in the `ant` CLI or the Console, not in a chat turn. The manager writes the new agent in one of those two places, and the server then drives agents that already exist in the workspace.